**I've created a session in Claude Managed Agents. How do I actually talk to it and see what comes back?**

You exchange events with it. Claude Managed Agents (beta) has three event endpoints per session:

```
POST /v1/sessions/{session_id}/events         SendEvents
GET  /v1/sessions/{session_id}/events         ListEvents
GET  /v1/sessions/{session_id}/events/stream  StreamEvents
```

SendEvents carries your input, such as a user message or a tool result. For reading, choose between polling and streaming. ListEvents returns a paginated list and suits polling. StreamEvents delivers events over server-sent events (SSE).

The Python and TypeScript methods are `client.beta.sessions.events.send`, `list` and `stream`. Go uses `client.Beta.Sessions.Events.Send`, `List` and `StreamEvents`, where the last name is `StreamEvents` and not `Stream`.